**Q: There are only two of us, and our deploys run on GitHub Actions. Workload Identity Federation sounds like an enterprise thing, so I figure it isn't meant for a team our size. Am I wrong?**

You are. Anthropic presents Workload Identity Federation (WIF) on the Claude Platform as suited to the whole range, from a two-person startup running GitHub Actions to an enterprise with detailed credential policies. In both cases the stated benefit is the same: you authenticate with the Claude Platform the same way you authenticate with the rest of your stack. For your setup, a GitHub Actions token is one of the identities that WIF accepts, and the Claude Platform exchanges it for a short-lived, scoped credential instead of a static API key.